**Q: How do I get rid of the "legacy Claude in Slack bot is retired" notice in a channel? I set the channel's version to Inherit and it still shows up.**

**Inherit** works only when the workspace, or the **Slack** page above it, is set to **New**, so check what the channel is inheriting from. Go to `claude.ai/admin-settings/claude-tag` and look at **Claude Tag version** on the **Advanced** tab of the channel's page, then on the **Advanced** tab of its workspace's page. A value of **Legacy (disabled)** is what produces the retirement notice, so set it to **New**. After the change, the next mention in that channel gets a reply from Claude.